**Q: Am I right that the ELA student page layout in `k12-lesson-plan-creation` is a starting point to adapt, and what's in it?**

Yes. The skill's ELA reference (anthropics/k12-teacher-skills) tells Claude to start from this layout and adapt it when a student page is emitted:

```
sections:
  "Before you read"        from_shared:anchor_task ; answer_box if a written prediction
  "Text"                   from_shared:passage   (omit when the text isn't reproduced)
  "Read and respond"       for each question k:
                             group[ {type: from_shared, key: qk, label: "k"},
                                    answer_box ]
                           page_break
  "<exit heading, kid-facing>"     group[ from_shared:exit_ticket, answer_box ]
```

`from_shared` pulls content registered under `shared` in `lesson.json`. "Before you read" shows the anchor task, with an `answer_box` if students write a prediction. "Text" is omitted when the passage isn't reproduced. "Read and respond" groups each numbered question with an `answer_box`. After a `page_break`, a kid-facing heading groups the exit ticket with its own `answer_box`.